Connecting to the local `ide` MCP server in VS Code takes a secret that changes regularly. Every time the Claude Code VS Code extension activates, it creates a new random auth token and saves it in `~/.claude/ide/<port>.lock`, or under `$CLAUDE_CONFIG_DIR/ide/` when VS Code was started with that variable. The Claude Code CLI can connect only by presenting this token, and it does so in the header named `X-Claude-Code-Ide-Authorization`.